**Q: Claude just called `create` on a memory file that's already there. Isn't that a bug? I assumed `create` was only ever for brand-new files.**

It isn't a bug. The tool description Claude sees for the Claude API memory tool (`memory_20250818`) says `create` "creates or overwrites" a file, so your handler, the code in your application that carries out Claude's file requests, should be ready for `create` calls on existing paths.

You have two acceptable ways to respond. The reference behavior is to refuse and return `"Error: File {path} already exists"`, for example `Error: File /memories/notes.txt already exists`. Replacing the old contents with the new `file_text` is also a valid implementation choice. If you refuse, put the message in the `content` of the `tool_result` and set `is_error` to `true`.